**Timeline: the morning around the NTT, Mizuho and Mercari conversation at Code with Claude**

The Code with Claude schedule placed a cross-industry conversation near the start of the day. These entries show where it fell and what it contained.

**08:30–09:30.** The day opened with check-in and breakfast.

**09:30–09:45.** Boris Cherny of Anthropic was listed for the community general session on the Founder stage.

**10:00–10:30.** The Founder stage was then assigned to "Building AI-native across industries with NTT, Mizuho and Mercari." Its three speakers were Takashi Ebihara of NTT Inc, Tatsuto Fujii of Mizuho Financial Group, Inc., and Carlos Donderis of Mercari. Telecommunications, banking and consumer commerce were the fields represented, and these leaders compared what building AI native looks like across them.

The content of the session had a chronology of its own. Looking back, it dealt with where each company had placed its first serious bet. It addressed what getting from pilots to production had required. Looking ahead, it covered the bets that are coming next.

**Also starting at 10:00.** Two other sessions overlapped with the NTT, Mizuho and Mercari conversation. On the Builder stage, Jason Tangen of the University of Queensland was scheduled from 10:00 to 10:30 with "What happens when domain experts can finally build." The workshop "How we Claude Code," with Jason Schwartz of Anthropic, was set for 10:00–10:45.